# Comparison: AI that answers and AI that acts in financial services

Anthropic's guide "Claude for the financial industry" separates two things that an AI system can do for a firm: answer questions about the work, or act on the work. The term agentic AI refers to systems that act on the work instead of only answering questions about it.

**Getting answers.** Anthropic says that Claude has changed how teams get answers, and that firms use Claude for chat and research.

**Executing work.** For execution, Anthropic points to two products. Claude Code, which serves quantitative and engineering teams, has in Anthropic's account transformed how engineers build software. Claude Cowork handles project-level work across files and apps, and Anthropic says it has extended the same execution power to analysts and operators who work mainly with documents and data.

**Not an either-or choice.** Most firms run more than one Claude product, according to Anthropic. The lineup also includes Claude for Microsoft 365, meant for time spent in Excel, PowerPoint and Word, and the Claude Platform and Claude Managed Agents, with which firms build and deploy custom applications on Claude.

**How far agentic AI had spread.** A 2026 NVIDIA survey that Anthropic cites put the share of financial services firms using or assessing agentic AI at 42%. Knowledge management and retrieval were the top overall use cases for AI agents for more than half of them (56%). Anthropic argues that agentic AI is today's instance of an old habit: across trading, underwriting, lending and advising, the industry has historically been quick to take up any technology that gives it an edge in research and productivity.